Workloads at a crane-rental marketplace already authenticate with AWS IAM, and the platform lead wants the link between Claude agents and the private availability MCP server to reuse that identity instead of hand-copied secrets.

That is programmatic access for MCP tunnels on Claude Platform (research preview), built on Workload Identity Federation. Turning on **Set up programmatic access** while creating a tunnel in the Claude Console takes three things:

1. A registered OIDC issuer for the identity provider whose tokens the tunnel stack (the software deployed in your network) presents. AWS IAM is one example; a Kubernetes cluster, Google Cloud and GitHub Actions are others.
2. A federation rule with the `workspace:manage_tunnels` scope.
3. That rule's service account added to the tunnel's workspace, because the Tunnels API authorizes against the service account's workspace memberships.

The toggle appears only if the lead's role can manage federation rules.